Priya maintains a Model Context Protocol (MCP) server that lets teammates search their own email over HTTP. For now, everyone pastes the same shared password into a config file, and she cannot tell who ran which action. She wants a standard login design.

MCP authorization fits this case, and its core framework is OAuth 2.1, the IETF draft `draft-ietf-oauth-v2-1-13`. Under OAuth 2.1, Priya's MCP server is a resource server: it validates access tokens and doesn't issue them. The MCP client acts on behalf of a user. An authorization server authenticates that user and issues the tokens. Any identity system that meets the requirements works.

Authorization is optional for MCP servers but strongly recommended for user-specific data and for auditing. The OAuth flow is for HTTP-based transports. A server that uses the stdio transport should retrieve credentials from the environment instead.